Someone who sees a model switch in a chat with a Claude Opus model or a Claude Fable model should look for the Help Center article written for that family, since the explanation for Claude Sonnet 5.5 and Claude Sonnet 5.6 is separate. The two titles are "Why Claude switched models in your conversation with Fable models" and "Why Claude switched models in your conversation with Opus models". Anthropic designs its safeguards to fit the capabilities of each model.